The IT lead of a game studio is rolling out Claude Code through Google Cloud's Agent Platform. Requests should go to the studio's own cloud project, and they should pass through the LLM gateway that the studio already operates.

Two environment variables cover these two needs. `ANTHROPIC_VERTEX_PROJECT_ID` holds the GCP project ID that Google Cloud's Agent Platform requests are addressed to. `ANTHROPIC_VERTEX_BASE_URL` overrides the Agent Platform endpoint URL, and it is meant for custom endpoints or for routing through an LLM gateway.

He places both under the `env` key of `~/.claude/settings.json`, so they apply every time `claude` runs:

```json
{
  "env": {
    "ANTHROPIC_VERTEX_PROJECT_ID": "<gcp-project-id>",
    "ANTHROPIC_VERTEX_BASE_URL": "<gateway-url>"
  }
}
```

The base URL is only an override, so a team with no gateway or custom endpoint has no reason to set it.